An events coordinator asks her developer, Tom, whether their Zoom bot can enter a webinar rehearsal as the person running it or only as a guest.

That choice lives in the `role` field of the JWT signature, the server-generated JSON Web Token that every Zoom Meeting SDK join requires. The bot authentication reference in the Zoom plugin (Anthropic's knowledge-work-plugins repository) gives two values. A `role` of 0 joins as a participant, meaning an attendee. A `role` of 1 joins as host, and this requires being the meeting owner or having the host key.

The plugin's example signing function takes the value as its last argument:

```javascript
function generateSignature(sdkKey, sdkSecret, meetingNumber, role)
```

Tom passes 0 for an ordinary attendee join. He uses 1 only where the owner or host-key condition is met.